# What the ecosystem tests of the Anthropic TypeScript SDK check

The Anthropic SDK for TypeScript, published as `@anthropic-ai/sdk`, has a suite in the `ecosystem-tests/` directory of the anthropics/anthropic-sdk-typescript repository that tests the package in the form users receive it. The SDK is packed into a tarball with `npm pack`, installed into small projects, and exercised against a local mock server, `mock-server.mjs`. The goal is to check what users actually get across runtimes, module systems, TypeScript configs, package managers and bundlers.

Isolation comes from where the projects run. Each project is copied to a temporary location next to a copy of `.pack/`, the directory that holds the tarball, so nothing resolves from the repository's `node_modules`. The temp copy of a failed project is always kept. Passing `--keep` to `pnpm test:ecosystem` keeps the other copies as well, and `--jobs N` runs projects in parallel.

The commands a project runs, called steps, receive two environment variables. `ANTHROPIC_BASE_URL` points at the mock server, and `ANTHROPIC_API_KEY` holds a key, so a client created with `new Anthropic()` needs no options. That key is not a credential. It is a fixed fake value that only the mock server accepts. Where code has to name a key explicitly, as in a bundler `define` or a Worker binding, it reads the same value from `ECOSYSTEM_TESTS_FAKE_KEY`, and a project must never reference `ANTHROPIC_API_KEY` explicitly.

The mock server also acts as a checker. When the SDK builds a request incorrectly, the server replies with a 4xx status and a message beginning with `mock:`. The test then fails at the call that sent the bad request.